**A helper from a second repository skips its checks**

Viktor works in his company's API repository, which he approved in Claude Code long ago. He brings a neighboring repository of deployment tooling into the session to use a helper defined there. The helper does its job, but the validation script written in its file stays silent.

Viktor added the folder with `--add-dir`, and it lies outside his trusted workspace's repository. In Claude Code, such a folder must be trusted separately. The subagents in its `.claude/agents/` directory have frontmatter hooks, which are hooks defined in the subagent's markdown file, and these don't inherit the workspace's trust grant.

The fix is to accept the workspace trust dialog for the added folder itself. Until then the subagent still runs, while Claude Code skips its frontmatter hooks and logs an error to the debug log explaining how to trust the folder.